**Event names and `matcher` in Claude Code plugin hooks**

The event name and the `matcher` are the two parts of a Claude Code plugin hook's definition to check when the hook loads but never fires. An event name is case-sensitive and has to match exactly, as in `PostToolUse`. The `matcher` matters for tool events such as `PostToolUse`, where it must match the name of the tool. Check these after confirming in the plugin's `/plugin` details that no same-named plugin registered its hooks instead.